The Ontra MCP Server, which lets Claude and other AI tools query a user's Ontra data directly, provides five tools. Its Claude marketplace listing names them as follows:

```
atlas_list_accounts
atlas_search
atlas_get
atlas_discover
system_info
```

Four of the five names begin with the prefix `atlas_`, and `system_info` is the only one that does not. The listing gives the tool names without individual descriptions.